`output_config` is where a Messages API request to Claude Sonnet 5.6 sets effort. Effort governs the amount of thinking the model does, and on this model no other request parameter has that role. In the Python SDK the setting is a dictionary passed alongside the other arguments:

```python
client.messages.create(
    model="claude-sonnet-5-6",
    max_tokens=4096,
    messages=[{"role": "user", "content": "..."}],
    output_config={"effort": "medium"},
)
```